**Why a teammate gets another version of the requested family**

You ask for `opus`, an alias for a model family, and a teammate in an experimental Claude Code agent team starts on the newest version of that family that is still allowed. This happens on the Anthropic API and on Claude Platform on AWS when the alias is blocked. Providers that use provider-specific model IDs get no such swap. The check behind it compares each teammate's selected model with the `availableModels` allowlist.